Ingrid's newsroom tool reads two shared documents through a Model Context Protocol (MCP) server and needs to know when either is edited. Her older code made a dedicated subscribe call for updates, and she is porting it to the stateless design.

SEP-2575 ("Make MCP Stateless"), a Final proposal created 2025-06-18, moves this job into the `subscriptions/listen` RPC. Its `resourceSubscriptions` field, inside the `notifications` object, subscribes the client to `notifications/resources/updated` for specific resource URIs and replaces the `resources/subscribe` RPC. Ingrid lists both URIs in one string array:

```json
"notifications": {
  "resourceSubscriptions": ["<URI of style guide>", "<URI of story budget>"]
}
```

The field is distinct from `resourcesListChanged`, a boolean that requests `notifications/resources/list_changed`. Each type is opt-in, so setting one does not request the other.

SEP-2575 does not reflect changes after finalization; the current MCP specification is authoritative.